The Owner field in an internal Agent Skills registry identifies the team or individual responsible for maintaining a Skill. Beside it, Purpose states which workflow the Skill supports, and Version gives the version that is currently deployed. An enterprise keeps these three for every Skill, together with Dependencies and Evaluation status, in a registry that it maintains internally.